Visitors to a museum's audio-guide kiosk watch Claude's answer appear word by word, and sometimes it stops early. The Go developer wants to know whether the API reported a problem or the kiosk lost its network.

The Claude API Go SDK separates the two through the stream's error. When the API sends an error event in a stream, `errors.As(stream.Err(), &apierr)` succeeds, where `apierr` is a `*anthropic.Error` variable. A connection failure, a client timeout (the SDK stopped waiting), or a connection that drops in mid-stream appears as any other error that isn't `nil`.

```go
var apierr *anthropic.Error
err := stream.Err()
if errors.As(err, &apierr) {
    // error event from the API: inspect apierr.Type()
} else if err != nil {
    // connection failure, client timeout, or dropped stream
}
```

An error event's HTTP status is the stream's 200 or is missing, so `Type()` is the value to check.